Recruiting records such as people, applications, jobs, openings and tasks each have a matching tool when Gem is connected with Claude. For a person there are two, `get_person` and `add_note_to_person`. The other record types have one apiece: `get_application`, `get_job`, `get_opening` and `get_tasks`. Gem's Claude marketplace listing shows all six as tools of the Gem MCP, its connection for using Gem data in Claude.